**Catching competitor changes every month with Claude Cowork**

Competitors ship and reprice without notice, so a saved custom skill like `/competitor-comparison` can be rerun monthly with this prompt:

```
Set up a scheduled task for the 1st of each month: run /competitor-comparison against the competitor's public pages and the sources in this folder, refresh the Excel matrix, and draft a summary of what changed for me to post to #competitive.
```

Local folder access during the run requires a powered-on, awake computer with the Claude desktop app open. This Claude Cowork feature is the scheduled task, which you can also create from Scheduled in the sidebar.